# On-call card: reading the outcome of an EFS attach request

Keep this card near any job that attaches a customer-owned bucket to a workspace through the Claude Admin API. Attaching tells Anthropic to store that workspace's Sealed Safety Data in your bucket under Enterprise Frontier Safeguards (EFS), which is in beta.

**The request failed.** Start with `error.details.error_code`, which identifies the cause. Then read `message`. With the documented attach codes, a failure leaves everything unchanged unless `message` lists changes that were saved.

**The code is `human_review_on_with_external_storage`.** Anthropic Human Review is on, and EFS needs it off. A save in the Claude Console turns it off for you, taking up to 2 hours, but an Admin API attach alone doesn't. Include this entry in `inference_data_privacy` in the same request:

```python
"human_review": {"type": "disabled"},
```

Once review is off, the workspace's Safety Cases are reviewed by your own team.

**The `message` says the workspace can't move to your own storage.** A workspace on Legacy Zero Data Retention (ZDR) moves to EFS when the bucket is attached. When that move fails with this message, create a workspace with the bucket already attached.

**The request succeeded.** Don't rely on the `active` status or on reading the workspace back, since neither shows that the attach has taken effect. Look in the bucket for new objects under either prefix:

- `slab/`
- `safeguards-data/slab/`

**The bucket is shared.** If a different workspace already sends data to it, new objects tell you nothing about this attach. Ask your Anthropic account team before you send real traffic.